Claude Tag connectors, which give Claude its own credential for a tool, can be added for any service that has an HTTP API. Most of the work teams hand to Claude falls under six categories: knowledge and docs, code, data warehouse, monitoring, issue tracking, and go-to-market. Admins should begin with whichever categories match what their teams already do.